All that a music-school developer received from the Azure administrator was a hostname: `my-resource.services.ai.azure.com`. The lesson-plan agents on the school's self-hosted Claude Managed Agents server are supposed to call models there.

That address is a Microsoft Foundry resource. Its hostname has the form `<resource>.services.ai.azure.com`, and the first part is the resource name that the server wants. In the settings file, set `inference.provider` to `foundry` and `inference.foundry.resource` to that name:

```yaml
inference:
  provider: foundry
  foundry:
    resource: my-resource
```

Only `my-resource` goes in the field, without the rest of the hostname. The credential comes from the server's environment. The developer can set `ANTHROPIC_FOUNDRY_API_KEY` to a Foundry API key, or leave that variable unset so that the server authenticates with Microsoft Entra ID. A Claude API key isn't needed under `foundry`.